A product that sends some customer requests to Claude Haiku 4.5 and others to Claude Opus 4.8 can find both models on one support list. That list also holds Claude Haiku 5.5; Claude Opus 5.6, 5.5, 5, 4.7, 4.6 and 4.5; Claude Sonnet 5.6, 5.5, 5 and 4.6; and Claude Fable 5.2, 5.1 and 5. These are the models for which the Claude API's Messages API supports Enterprise Frontier Safeguards (EFS) for customer traffic, a beta offering in which the company or its customer holds the safety data bucket.